Two tickets are due the same afternoon at a bus-scheduling company: send the dispatch assistant's traffic through the corporate proxy, and shut the old path to the internet. The assistant depends on a running MCP tunnel in Claude Enterprise, so the order of the tickets matters.

If the tunnel client, the stack component that connects to Anthropic, never received the HTTP forward proxy's address, it's still connecting directly. It passes the Verify connection checks in that state, and it loses its connection when the egress policy or the network team closes the direct route.

Ask the network team to hold the second ticket and keep the direct route to Anthropic open. Apply the proxy change, then run the tunnel client's `doctor` command. The route can close once both `relay.anthropic.com` hostnames show a `path` line naming the forward proxy and an `auth` line starting with `OK`.